**List Workspaces For Service Account (Claude API)**

"List Workspaces For Service Account" belongs to the Claude API's organization endpoints and lists the workspaces of one service account. It uses the GET method, and the account is identified by `{service_account_id}` in the path:

```
GET /v1/organizations/service_accounts/{service_account_id}/workspaces
```

Requests must carry an OAuth access token with the `org:admin` scope. The endpoint does not accept Admin API keys.